Before her thesis meeting, a graduate student wants a long paper marked with highlights and notes. She would like help deciding what to mark, but she also wants to check the suggestions as they come in instead of receiving a fully marked file at the end.

The `/pdf-viewer:annotate` command in the PDF Viewer plugin, from Anthropic's anthropics/knowledge-work-plugins repository, works in that collaborative way. It walks through the document, and Claude proposes and applies markup section by section. The markup can be highlights, notes and stamps. The student reviews each batch in the plugin's live interactive viewer, so she sees the changes on the page as the walk-through proceeds.

```
/pdf-viewer:annotate
```

When the review is done, she can download the annotated PDF from the viewer toolbar.